An engineer at a publishing company moved from always-on machines to starting one machine per Claude Code session. She reused her old launch settings, which allowed several sessions per machine. Each runner now logs a warning at startup, and the extra slots stay empty.

This behavior is expected with on-demand runners in Claude Code self-hosted environments (public beta on Team and Enterprise plans). The orchestrator hands her `spawn-runner` hook a work order, the JWT that a spawned runner registers with. A session-bound work order registers exactly one runner, bound to that session, so any higher capacity only adds slots that never receive work.

Spawned runners should use `--capacity 1`. In this command, the secret file holds the work-order JWT:

```bash
claude self-hosted-runner --environment-secret-file <work-order-file> --base-dir '<writable-dir>' --capacity 1
```